A team wants to see which thinking blocks its conversations lose on a Claude model with preserved thinking, where each block must match the system prompt, tools and messages that came before it. The team resends the complete history, changing no thinking block, to the Messages API with adaptive thinking and a `block_binding` object. This beta call is the `drop_block` measurement request:

```http
POST /v1/messages
anthropic-beta: thinking-binding-controls-2026-08-01

{"model": "<target model>",
 "max_tokens": 4096,
 "thinking": {"type": "adaptive",
              "block_binding": {"prefix_mismatch_behavior": "drop_block"}},
 "system": ...,
 "tools": [...],
 "messages": [...]}
```